**Q: Can I test Claude for Word telemetry against a plain `http://` collector, maybe one on localhost?**

It may not work, and the result depends on the browser. Claude for M365 (the Claude add-ins for Excel, PowerPoint, Word, and Outlook) exports telemetry from each user's browser, so browser rules apply to every request sent to your OpenTelemetry collector. Browsers block requests from the add-in to most `http://` addresses. The user's own machine, such as `localhost`, is a partial exception: some browsers allow it and others do not.

Set `otlp_endpoint`, the setting that holds the collector's base URL, to a full URL that starts with `https://`, such as `https://otel-collector.example.com`.